Mateo handles finance for a furniture exporter whose customers pay in several currencies. He thinks about today's exchange rate, rates for later dates and how much currencies might swing, and he wonders whether one Claude add-on touches all three.

The LSEG Connector, offered by London Stock Exchange Group in the Claude marketplace, lists four tools whose names begin with `fx_`, where FX stands for foreign exchange:

- `fx_spot_price`
- `fx_forward_price`
- `fx_forward_curve`
- `fx_vol_surface`

By their names, two are price tools (spot and forward), one is a forward curve tool and one is a volatility surface tool. They are four of the 20 tools that the listing names. The listing also says that the connector gives real-time access to LSEG's market data through natural language interactions. Mateo can add it from the "LSEG" page on claude.com with "Add to Claude".